**From a fresh key pair to a confirmed reload**

Getting a replacement certificate into service on a Claude Enterprise MCP tunnel starts at your own certificate authority, which produces a new `tls.crt` and `tls.key` within the server certificate requirements. Those files go nowhere until they pass the server certificate check. After a pass, every install receives both files, and you finish by looking in the `mcp-proxy` log for evidence of the reload. Issue, check, write and confirm are the four steps of renewing your own server certificate.